Managed Agents on Claude Platform, where prompt caching has beta status, keeps caching always on. There is no opt-in step, unlike the Messages API, where a developer enables caching with the `cache_control` field. Cache entries in Managed Agents use a 5-minute lifetime by default. Both cache reads and cache writes show up in the session's usage, so that is where to look for caching activity.